**Q: I'm laying out a plugin that has hooks and also a couple of helper scripts. How does the plugin-dev sample plugin arrange those?**

It uses two separate script locations. In `code-quality`, the sample Claude Code plugin in the `plugin-structure` skill of `plugin-dev` (repository `anthropics/claude-plugins-official`), the hook configuration is `hooks/hooks.json`, and its script is kept next to it at `hooks/scripts/validate-commit.sh`. A different `scripts/` directory at the plugin's top level holds `run-linter.sh` and `generate-report.py`. The plugin's `lint` command calls `run-linter.sh` from that top-level directory.

```
hooks/
├── hooks.json
└── scripts/
    └── validate-commit.sh
scripts/
├── run-linter.sh
└── generate-report.py
```